A junior developer sees a red build on her plugin's test job and assumes a score was too low. She spends an hour rewording prompts before noticing that she had broken a case file.

Exit code 1 from `claude plugin eval`, Claude Code's plugin test runner (v2.1.269 or later), means the suite failed, and a low score is only one possible cause. Others include:

* a case file that failed to load
* a run that failed to start or ended on an API error
* no cases found
* no way to ask for trust of the plugin directory
* an invalid option
* a failed `--json` write

Exit code 0 means every case scored at or above `--threshold`, the pass mark, and nothing else failed the run. After a 1, she should identify which cause applies before editing the plugin.